A tester of a smart-mirror app asked "What's the weather?" and got conditions for a city she had never mentioned. The app uses the Claude API with Claude Sonnet 5.6 and a `get_weather` tool whose `location` parameter is required.

Claude can guess tool inputs that the user never supplied, and this applies particularly to Claude Sonnet, the family that includes Claude Sonnet 5.6. The `tool_use` block, which carries the requested call, might look like this:

```json
{
  "type": "tool_use",
  "id": "toolu_01A09q90qw90lq917835lq9",
  "name": "get_weather",
  "input": { "location": "New York, NY", "unit": "fahrenheit" }
}
```

Neither value came from the tester. The behavior is not guaranteed, especially with more ambiguous prompts and less capable models, so the app should not depend on it. Claude Opus, including Claude Opus 5.6, is much more likely to recognize the missing location and ask.